Dana manages internal tooling at a logistics company on Claude Enterprise. Several teams have asked her who is supposed to get the company's shipment-tracking add-on, and she has been answering from a spreadsheet that nobody keeps current.

The List Plugin Installation Settings endpoint of the Claude API's Plugins API answers the question directly. For an organization-owned Plugin, it returns the installation settings, which are the records that say which members the Plugin is for. The call is:

```
GET /v1/organizations/plugins/{plugin_id}/installation_settings
```

Results are ordered with the most recently created setting first, so the newest audience Dana's team added appears at the top. The Plugins API is available to Claude Enterprise organizations only, and this path covers Plugins owned by the organization; for a Plugin owned by an individual member it returns 404.